**When a bucket is already registered**

Registering the same bucket twice for Enterprise Frontier Safeguards customer-owned storage, a beta feature, doesn't work, because Anthropic refuses the second request. The earlier record, called an External Storage in the Admin API, can be looked up instead. To locate it, list your External Storage with this request:

```
GET /v1/organizations/external_storage
```